Cleaning up after a retired supply-ordering assistant, a restaurant chain's developer lists the Kubernetes Secrets in the namespace. He can't tell which ones belong to Claude's private link, and one name differs from his old notes.

A Helm install of a Claude Enterprise MCP tunnel uses these Secrets:

- `mcp-tunnel` holds the certificate authority (CA) and server certificate, stored by setup.
- `tunnel-connect` holds the connect token.
- `tunnel-setup` holds the setup token.
- `tunnel-ca` holds your own CA.
- `tunnel-tls` holds your own server certificate.

A name changes when a connect token or your own CA is replaced, and he did replace the connect token last year. Before deleting, he looks up the actual names:

```bash
kubectl -n mcp-tunnel get secrets
```

He notes the `mcp-tunnel` Secret and each one that he created for a token, a CA, or a certificate.